**`tools/list`**

`tools/list` is the MCP request that asks a server what tools it has. Claude sends it when it connects to an MCP server, the program that supplies Claude with callable tools. A developer can issue the identical request by hand to inspect a server. Against a Streamable HTTP server running locally at `http://localhost:3000/mcp`, it is a JSON-RPC message with empty `params`, and the `Accept` header must be present:

```bash
curl -sS -X POST http://localhost:3000/mcp \
  -H 'Content-Type: application/json' \
  -H 'Accept: application/json, text/event-stream' \
  -d '{"jsonrpc":"2.0","id":2,"method":"tools/list","params":{}}'
```